# Questions About the Overhead of the Wait Tool in the Claude API

Async tools let an application answer a slow custom tool call immediately with a *running result* (`status: "running"`) and deliver the outcome afterward as a *late result*. They require a model that supports async tools and a tool loop of your own. The *wait tool* gives Claude a way to wait for the outcome.

**How small can the wait tool's entry be?** Two fields are enough, and both have fixed values:

```json
{ "type": "wait_20261101", "name": "wait" }
```

The entry accepts two optional fields. One is `cache_control`, which works as it does on any tool. The other is `max_wait_seconds`.

**What does `max_wait_seconds` accept?** It takes a whole number of seconds between `1` and `86400`, and it states the longest that a single wait can last. The API passes the number to Claude without enforcing it, so your application applies the limit.

**Does declaring the wait tool change the prompt?** It might. When the entry is in `tools`, the API might insert a short paragraph into the system prompt. Input tokens don't include that paragraph, although it occupies some of the context window.

**Are the results themselves changed?** Yes. The API attaches short text of its own to running results and to late results, and that text does count toward input tokens.

**Does the length of my output matter?** For late results it does, because the API adds one or two tokens per line. A 300-line log sent as a late result gains 300 to 600 tokens from this per-line addition.

**Does my code have to produce or read this text?** No. Your application neither writes nor parses any of it.